**From a staging organization to a production organization**

A company records Claude Opus 5.6 conversations under its staging organization on the Claude API, then resends them under its production organization. Unless the two are linked, the API discards the thinking blocks in those conversations. There are two ways forward. One is to send each saved conversation back through the organization that created it. The other is to ask the account team about linking the company's own organizations. The cause is the account restriction on Claude Opus 5.6 thinking blocks, which function only in the producing account or a linked account.